Someone who wants Claude to build a Progressive Web App (PWA) through Exotool does not need to hold an Exotool account beforehand, because the sign-in page offers a way to sign up for one. The starting procedure, according to the marketplace listing, is to connect the connector and sign in. That connector is the Exotool connector, and it is included with the Exotool plugin.